**Q: I assumed `sources.instructions` in `anthropic_beta_claude_tag_slack_workspaces` is a single object, just like `sources.guest_policy`. Is that right?**

No, it is a list. In this data source of the Anthropic Terraform provider, `items.sources.guest_policy` names the one settings level the guest policy comes from, whereas `items.sources.instructions` lists every settings level that contributes text to `instructions`. The entries run broadest first, in the order their text is joined, and the list is empty when no level contributes.

The elements do share their shape with `items.sources.guest_policy`. Each has the same six read-only nested attributes: `default`, `slack_channel`, `slack_default`, `slack_grid_channel`, `slack_parent_channel` and `slack_workspace`.